The clinical-trial-protocol skill (anthropics/healthcare GitHub repository) opens with a choice of mode. When the skill is invoked, it tells Claude to display a welcome message with mode selection and then wait for the user to pick one of three options:

- 1: Research Only
- 2: Full Protocol
- 3: Exit

The workflow that Claude executes afterward depends on the selected mode.